Oluwaseun is turning a hotel group's event-planning bot into written guidance for the main assistant. His first draft runs for pages, listing every step down to reading the customer's message, and none of the rules say why they exist.

The fold step of Anthropic's single-agent-loop-kit, which converts a subagent into a skill and tools, offers a standard for the skill body, the instructions the agent reads after loading a skill. The kit advises writing it "the way you would brief a capable colleague." Such a briefing contains three things: the goal, the steps that are not obvious, and the reason behind each rule. It leaves out what the model would do anyway.

Applying that, Oluwaseun states what a finished event booking looks like, keeps the steps a newcomer could miss, adds a reason next to each rule, and cuts the lines that spell out routine behaviour.